Lawyers who litigate in trial courts are the audience for one of the plugins in the Claude marketplace on claude.com. That plugin connects Claude to U.S. state trial court data, according to its marketplace page. The short name is Trellis, and the listing spells it out in full as "Trellis - Claude for Trial Court Litigators".